An onboarding portal at an insurance broker will display Claude projects, chats, files, and recent events side by side. While sketching the data layer, the developer needs to know how many ways of fetching "the next batch" to support.

The Compliance API has two pagination schemes, chosen by endpoint family:

| Endpoints | Order | Send | Returned |
| --- | --- | --- | --- |
| Activities | Newest first | `after_id`, `before_id` | `first_id`, `last_id` |
| Chats, chat messages | Oldest first | `after_id`, `before_id` | `first_id`, `last_id` |
| Organizations, projects, project attachments, users, roles, role permissions, groups, group members | Endpoint-specific | `page` | `next_page` |
| Local and remote sessions, session messages | Sessions newest first; messages oldest first by default | `page` | `next_page` |

The first two rows use cursors and the last two use page tokens. The portal needs both: cursors for events and chats, tokens for projects. Files need neither, since each file is retrieved individually by ID.